**Is Claude down? I got a message about "unexpected capacity constraints."**

*It refused to answer me just now, so I figure there's an outage.*

This isn't an outage. The message "Due to unexpected capacity constraints, Claude is unable to respond to your message. Please try again soon." appears when Claude's infrastructure is under high demand system-wide. The system is working normally and is managing heavy load across all users. Capacity constraints are temporary, so the thing to do is wait a few minutes and then try your message again.